Three bounced calls in a row are enough to make a small business owner give up on a prospect list, however strong the remaining rows may be. Only the first ten rows get the opportunity to win the owner's trust, and an outdated directory such as an association roster can fill them with businesses that have closed. The remedy is a quick check, before adding any company, that it is still in existence and appears active. Anthropic's lead-finder skill in the Small Business plugin gives Claude both this reasoning and the instruction.